Before a lab member can run a colleague's Claude Science pipeline on their own compute, that machine needs a copy of the pipeline's scripts. Otherwise, using the pipeline is a matter of turning it on and asking Claude to run it, and changes the author makes reach them too. This describes a skill shared between teammates, which needs a Team or Enterprise plan.